**Routing table: where to take a Claude data retention question**

The right contact or reference changes with the platform through which Claude is used. Two terms appear in the table. Zero data retention (ZDR) means customer prompts and responses are not stored at rest after the response is returned, apart from legal compliance and combating misuse. HIPAA readiness allows data to be retained with safeguards for protected health information (PHI).

| You use | You want | Go to |
| --- | --- | --- |
| First-party Claude API | ZDR | Anthropic sales team, claude.com/contact-sales |
| Claude Platform on AWS | ZDR | Your Anthropic account representative |
| Claude Platform on AWS | HIPAA readiness | The requirements documented for Claude Platform on AWS |
| Claude Models on Google Cloud (Anthropic managed) | HIPAA readiness | The requirements documented for this offering |
| Amazon Bedrock | Retention or compliance controls | Bedrock's data retention and compliance policies |
| Claude Models on Google Cloud (Google managed) | Retention or compliance controls | Google's data retention and compliance policies |
| Claude Code through Claude Enterprise | Disabled features under ZDR, or how to request enablement | code.claude.com/docs/en/zero-data-retention |

The Bedrock and Google managed rows point away from Anthropic because the cloud provider is the data processor on those platforms. Their counterparts work differently. Claude Platform on AWS follows the first-party Claude API's retention policy, and on Claude Models on Google Cloud (Anthropic managed) Anthropic processes the data and grants ZDR on request.

The two HIPAA rows are kept apart on purpose: both platforms offer HIPAA readiness, each with its own requirements.

The last row serves Claude Enterprise organizations only. A Commercial organization that runs Claude Code with API keys under a legacy zero data retention (Legacy ZDR) arrangement will not find that arrangement described there.